Asking Claude a question from Java takes two moves: assemble the request, then hand it to the client. The Anthropic Java SDK collects the model, the max tokens value and the user's text into one parameters object instead of passing them to the call separately. That object is produced by `MessageCreateParams.builder()` and completed with `build()`. The Messages API request itself is `client.messages().create(params)`, and its result has the type `Message`.

```java
var client = AnthropicOkHttpClient.fromEnv();
var params = MessageCreateParams.builder()
    .model(Model.CLAUDE_OPUS_5_6)
    .maxTokens(1000)
    .addUserMessage("Name three kinds of renewable energy.")
    .build();
Message message = client.messages().create(params);
```